A platform engineer for an online tutoring product labels each outbound API route in the company gateway with its data handling status. The product uses an agent that grades practice essays in bulk, and he needs to know which paths share a label.

The agent runs on Claude Managed Agents, a beta product that uses the header `managed-agents-2026-04-01`. Its data handling status applies to three endpoints:

* `/v1/agents`
* `/v1/sessions`
* `/v1/environments`

All three get the same label. They are not eligible for zero data retention (ZDR), apart from self-hosted Managed Agents under Legacy ZDR, and they are not eligible for HIPAA. The HIPAA status covers all Managed Agents sub-features, including dynamic workflows, which let an agent write a program that runs many agents. He can also note that sessions are stateful and that transcripts persist until deleted.